# Which Claude API keys can be turned back on, and where

An organization that needs a Claude API key working again should first establish what state the key is in and what kind of key it is. The Enable API Key endpoint, part of the beta organization API, covers one situation: a key that is disabled. Its route is `POST /v1/organizations/api_keys/{api_key_id}/enable`.

| Situation | What to do |
|---|---|
| The key is disabled and is not an Admin API key | Call the Enable API Key endpoint |
| The key is a disabled Admin API key | Turn it back on in the Console, the only place where this is possible |
| The key is archived | It can't be turned back on |
| The key is expired | It can't be turned back on |

The difference between these states matters when planning automation. Being disabled is reversible: after a successful call, the key's `status` field becomes `active`. An archived or expired key has no such way back. A script that loops over keys and enables each one should therefore select only the disabled keys, and it should set aside disabled Admin API keys for someone to handle in the Console.

For a key in the first row, the call needs very little input. There is a single path parameter, `api_key_id`, a string holding the ID of the API key. An ID looks like `apikey_01BcDeFgHjKmNpQrStUvWxYz`. The endpoint also accepts an `anthropic-version` header, which is a string and is optional.